Rafael builds an internal forecast of next period's Claude spending caps for a Claude Enterprise organization. Several engineers received temporary bumps, and he has been asking managers what each person's cap was beforehand.

The earlier figure is available from List Effective Spend Limits (`GET /v1/organizations/spend_limits/effective`), a beta Claude API endpoint supported for Claude Enterprise organizations only. When a member's own limit has an automatic raise, the row's `auto_raise.reverts_to` says what the revert will do. For a member who had a per-user limit before the raise, it has this shape:

```json
{
  "amount": "50000",
  "type": "amount"
}
```

The revert restores that `amount`, which is a string rather than a JSON number. Rafael must branch on `type`, because a second variant, `"type": "inherited"`, covers members who had no per-user limit for the period. In that case the revert removes the limit and any inherited limit applies again.